Most questions on a genealogy site are quick lookups, but now and then a member submits a tangled family tree and the team wants the research assistant to work harder on that one job. Editing the shared assistant before and after each such job is clumsy.

In Claude Managed Agents, one session can run at a chosen effort level. Create the session with the `agent_with_overrides` form of the `agent` parameter and put `effort` inside the override's `model` object. In Python:

```python
session = client.beta.sessions.create(
    agent={
        "type": "agent_with_overrides",
        "id": agent.id,
        "model": {"id": "claude-opus-5-6", "effort": job_effort},
    },
    environment_id=environment_id,
)
```

The stored agent stays unchanged and gains no new version. If the model does not support the level in `job_effort`, the request fails with a 400 error. Because this object replaces the agent's `model` object in full, it also clears any `inference_geo` pin that it does not repeat.